**Life cycle of a workspace in the Claude Admin API**

This timeline follows one workspace (`/v1/organizations/workspaces`) from creation to retirement, in the Python spelling of the Claude Admin API. The SDK accessor is `client.beta.organization.workspaces`, with the methods `create`, `retrieve`, `list`, `update` and `archive`.

**Creation.** The workspace begins with `create`, and `retrieve` or `list` reads it back later.

**Key setup, if a CMEK is used.** A CMEK is a customer-managed encryption key, represented by the external keys resource at `/v1/organizations/external_keys`. Its accessor, `client.beta.organization.external_keys`, has `create` and `validate`. No `ant` CLI command is listed for this resource, so plan on the SDK or the REST path for the step.

**Key attachment.** Control now returns to the workspace. Attaching the external key is a workspace update that carries the key's ID:

```python
client.beta.organization.workspaces.update(
    "<workspace-id>",
    external_key_id="ekey_...",
)
```

**Daily operation.** Two child resources sit under the workspace's ID:

- Members: `/v1/organizations/workspaces/{id}/members`, `client.beta.organization.workspaces.members`, or `ant beta:organization:workspaces:members`.
- Rate limits: `GET /v1/organizations/workspaces/{id}/rate_limits`, `client.beta.organization.workspaces.rate_limits`, or `ant beta:organization:workspaces:rate-limits`.

Both are distinct from their organization-level counterparts, `client.beta.organization.users` and `client.beta.organization.rate_limits`.

**Retirement.** The closing verb is `archive`; `delete` is not among the workspace methods. Call `client.beta.organization.workspaces.archive` from Python, or run `ant beta:organization:workspaces archive` from a terminal.